After negotiating a discount for its game-dialogue generator, a studio checks the unit price on its AWS bill, sees one cent as before, and suspects the deal never took effect. The unit price is the wrong place to look. On Claude Platform on AWS, and equally on Claude in Microsoft Foundry, usage is invoiced in Claude Consumption Units (CCUs), and the CCU price is fixed at $0.01 USD. A negotiated discount is applied when token usage is converted to CCUs, so it appears as fewer CCUs metered. Suppose the studio's usage rates at $1,000 at standard prices and its discount is a hypothetical 10 percent. The marketplace would receive 90,000 CCU instead of 100,000, each still priced at $0.01. To verify the discount, the studio compares the metered quantity with what standard rates would have produced.